# Troubleshooting: Listing Thread Events on Google Cloud (Anthropic Managed)

**Situation.** You have a command for List Session Thread Events, the beta Managed Agents endpoint that returns a thread's events, and you are unsure whether it is built correctly for Google Cloud (Anthropic managed). Compare it with this known form:

```bash
curl https://claude.googleapis.com/v1/projects/$ANTHROPIC_GOOGLE_CLOUD_PROJECT/locations/global/workspaces/$ANTHROPIC_GOOGLE_CLOUD_WORKSPACE_ID/invoke/v1/sessions/$SESSION_ID/threads/$THREAD_ID/events \
    -H 'anthropic-version: 2026-10-21' \
    -H 'anthropic-beta: managed-agents-2026-04-01' \
    -H "Authorization: Bearer $(gcloud auth application-default print-access-token)"
```

**Check the URL prefix.** The host is `claude.googleapis.com`. After it come the project, `locations/global`, the workspace and `invoke`. The segment `v1` occurs twice, once before `projects` and again after `invoke`, so the second one is not a typo to remove.

**Check both identifiers.** The endpoint has two path parameters, and each is a string. `session_id` selects the session and `thread_id` selects the thread. In the command above they come from `$SESSION_ID` and `$THREAD_ID`, and an unset shell variable leaves a gap in the path.

**Check the token.** The `Authorization` header carries the output of `gcloud auth application-default print-access-token`. The header is wrapped in double quotes so that the shell runs the substitution.

**Check the Anthropic headers.** This endpoint accepts `anthropic-version` (a string), `anthropic-beta` (an array of AnthropicBeta values) and `anthropic-workspace-id` (a string), and each of them is optional. The Google Cloud form sends the first two, with the values `2026-10-21` and `managed-agents-2026-04-01`. It has no `anthropic-workspace-id` header, and the workspace appears in the URL as `$ANTHROPIC_GOOGLE_CLOUD_WORKSPACE_ID`.